**Q: I thought hooks that run after tools can't stop anything. Can a `PostToolBatch` hook in Claude Code really halt Claude?**

It can. The batch's tool calls have already resolved by then, but returning `decision: "block"` or `continue: false` stops the agentic loop, the cycle of model calls and tool calls, before the next model call.

```json
{
  "decision": "block",
  "reason": "Review these changes before continuing."
}
```

The blocking message comes from the JSON `reason` or `stopReason` field, or from stderr when the hook exits with code 2. You see it as a warning in the transcript. It also stays in the conversation, so Claude sees it when the conversation continues.